**Q: Besides the printed text, does a `Bash` result in the Python Agent SDK tell me whether the command was cut short or is still running in the background?**

It does, through three more keys alongside `stdout` and `stderr`. `interrupted` is a boolean that says whether the command was interrupted. `backgroundTaskId` is optional and holds the background task's ID if the command is running in the background. `isImage`, also optional, says whether `stdout` contains image data, which is worth checking before you print it as text. All three come from `UserMessage.tool_use_result` for the built-in `Bash` tool.

```python
if result["interrupted"]:
    print("Command was interrupted")
if result.get("backgroundTaskId"):
    print("Background task:", result["backgroundTaskId"])
if result.get("isImage"):
    print("stdout contains image data")
```